Consider a team that activates its Amazon S3 bucket for Enterprise Frontier Safeguards (beta), later points the bucket at a different default encryption key, and then tries to connect its first workspace. Anthropic turns that Admin API attach request down. The reason is that Anthropic rechecks the bucket at attach time, and the key has changed since activation. This outcome applies when no workspace is using the bucket yet. The cause to look for is the changed default encryption key on the customer-owned storage bucket.